Labeling a Claude Managed Agents session can take two shapes at creation. A readable name such as `"Hello World Session"`, visible in logs and dashboards, suits people looking for a run. Application details like a job number fit better as user-provided key-value pairs, limited to 8 keys. The name is the optional `title` string, and the pairs form the optional `metadata` object.

```python
session = client.beta.sessions.create(
    agent=AGENT_ID,
    environment_id=ENVIRONMENT_ID,
    title="Nightly cleanup",
    metadata={"job": "42"},
)
```